The event history's tool calls need a full review when a client reconnects to a Claude Managed Agents session with async tools (beta). Follow the procedure for reconnecting without missing events, but don't skip those calls. A call can be waiting on the client while its thread is `running`, which means the latest idle event might leave it out.